**Evaluating an expression that Claude produced: demo versus production**

Passing a model-written expression to Python's `eval()` is bad practice, and production applications should choose something safer, for example a math parser or `ast.literal_eval`. The Claude Cookbook calculator tool recipe of April 3, 2024 does use `eval()`, but labels it as demonstration code. Beforehand, a regular expression filters the text down to digits, operators, parentheses and periods; afterward, the value is converted to a string. These lines come from the recipe's `calculate(expression)` function:

```python
expression = re.sub(r"[^0-9+\-*/().]", "", expression)
result = eval(expression)  # demonstration purposes only
return str(result)
```